The `auto` permission policy in Claude Managed Agents allows a tool call to pause and wait for approval. The policy is set on the agent toolset's defaults and is available in the Anthropic Go SDK from version 1.72.0. The application responds to a paused call from the loop that reads the session's event stream, answering it with `allow` or `deny`.